The resumption token is the means of continuing a `pause_turn` response when a Claude API request enables Resumable Messages, a beta feature. This applies to requests that use the advisor tool (also beta), where an executor model consults an advisor model mid-generation and a response can pause with that consultation still pending. Once Resumable Messages is enabled, continue the paused response with its token. A continuation request that enables Resumable Messages but carries no token can return a 400 error.